**Stopping automatic clipboard copies in fullscreen mode**

Releasing the mouse after selecting text puts that text on the clipboard in the Claude Code CLI's fullscreen rendering, a research preview. To copy only on request, toggle Copy on select off in `/config` and press `Ctrl+Shift+c` when you want the text. iTerm2, Ghostty, WezTerm, kitty, and other terminals with kitty keyboard protocol support accept `Cmd+c` as well. Pressing `Ctrl+c` while text is selected performs a copy rather than a cancel.